A support ticket at a camera-rental marketplace contains nothing but a run ID and the words "still not done". The on-call developer did not start this agent run, and he wants to read what has happened, watch what comes next and nudge it if necessary.

All three are covered by one command in the Anthropic CLI, which attaches to a Claude Managed Agents session that already exists:

```sh
ant beta:sessions connect sesn_011CZkZAtmR3yMPDzynEDxu7
```

It loads the transcript so far and then follows the session live. From the same screen he can send a message with Enter, interrupt the agent with Esc, or allow or deny a tool call that is waiting for approval. The exception is a session that is archived or `terminated`: he can still read it, but the view is read-only. An interactive terminal is required unless he adds `--web`.